**Q: I'm new to Google Cloud and I've been asked to get BigQuery working with Claude Tag. What kind of credential am I supposed to make, and where does it live?**

You need a service account and a JSON key for it. A service account gives Claude its own identity in Google Cloud, so it doesn't connect as a person. First, create a dedicated service account for the agent in the Google Cloud project that holds your BigQuery data. Second, create a JSON key for that account. That key file is what you later paste into the Claude Tag BigQuery connector's form. Google has guides for both steps: `https://cloud.google.com/iam/docs/service-accounts-create` and `https://cloud.google.com/iam/docs/keys-create-delete`.